The founders of a sales-coaching app spent months tuning their system prompt and tools. A large client now wants to hold its own bucket, and the founders wonder whether that client will be able to read their prompt work in the conversation records that land there.

On Claude Platform, when a customer holds their own bucket under Enterprise Frontier Safeguards (EFS), that customer's Transcripts leave out four things that belong to the serving company:

- the system prompt
- tool definitions
- MCP server definitions
- output schemas

The coaching app's prompt and tool definitions are therefore absent from the client's Transcripts. This behavior is stated for Claude Platform. The founders should tell the client about these omissions during setup, so that its reviewers know what to expect when they open a Transcript.